**Q: If I share a Claude Data dashboard with someone who lacks our warehouse connector, I assume they either see stale numbers or get to query with my access. Which is it?**

Neither, if you use live sharing. This Claude Data feature, in beta as of Anthropic's November 10, 2026 announcement, lets colleagues see up-to-date numbers when they open a shared dashboard, even if they don't have access to the connectors that keep that data current. A connector here is the link to a data source such as a warehouse or CRM. What viewers can do is limited: they see the results of the queries you've approved, and they can't run other queries with your access.